**Q: The TRES onboarding says it's going to run a "commit" after my wallets are uploaded. What does that mean here, and should it be instant?**

In the TRES Finance plugin's tres-onboarding skill, the commit is step 2, Data Collection (Commit). This step invokes the tres-data-collection-commit skill, which triggers on-chain data collection for the wallets you just uploaded in step 1. Don't count on it being instant: the commit may take some time, depending on how many wallets there are and on their history. The transition the skill gives Claude reflects that, reporting data collection as either in progress or complete before moving on to balance validation.